With `mcpFileDownloadsEnabled`, the Claude Desktop on 3P (third-party) key that saves files returned by tools of managed MCP servers, recent versions ask before the first file from each server. From then on, tool policy and permission mode decide. One case falls outside the key: a file inside a tool's answer, as from Google Drive or Microsoft 365, is saved at any value.